An organization can have Claude Code attach its redacted managed policy to the `claude_code.managed_settings_resolved` OpenTelemetry event (v2.1.274 or later) by way of server-managed settings, and users won't see the security approval dialog for it. The added data is the organization's own policy in redacted form, and the event carrying it already goes to that organization. The variable that server-managed settings set for this is `OTEL_LOG_MANAGED_SETTINGS`, with the value `1`.